A public library system would rather staff didn't send long audio recordings to Claude. Its developer compares each upload's size with a limit, and the Python handler throws a `TypeError` on one request.

The handler serves file checks, a beta part of Inference hooks that Claude Enterprise organizations receive with **Check files** on. In the file frame sent to the AI security server, `file.size_bytes` is an integer or null. It is `null` when Anthropic doesn't know the size as it sends the frame, and it can be a number the caller reported. `file.media_type` is best effort: read from the file's bytes where possible, otherwise the type the caller claimed, and `application/octet-stream` when neither gives one.

```python
f = frame["file"]
size_unknown = f["size_bytes"] is None
type_unknown = f["media_type"] == "application/octet-stream"
```

The library should decide in advance which verdict each unknown case gets.